When a user says "make a program that..." or asks "how do I automate...", the request is to build or automate something new, whether an app, program, bot, script, pipeline or integration. The KitScout plugin on the Claude Marketplace has a skill intended for that moment, ahead of any code being written. The skill is named before-you-build.